A large retailer's developer-tools lead, Hannah, expects 10,000 developers to sign in to Claude Code evenly over one hour. All of them sit behind 4 egress addresses, and she needs actual numbers for the config of the Claude apps gateway, which limits sign-in per client IP address.

Dividing 10,000 developers by 4 addresses gives 2,500 developers per address. Spread evenly over an hour, about 420 of them sign in during each 10-minute window. Doubling that figure covers retries and people who sign in to both Claude Code and Claude Desktop, and rounding up gives 1,000. Hannah sets both limits to that value in `gateway.yaml`:

```yaml
rate_limits:
  device_authorization: { max: 1000, window_seconds: 600 }
  device_verify: { max: 1000, window_seconds: 600 }
```

Here `device_authorization` limits sign-in starts and `device_verify` limits code submissions.